The Meeting SDK macOS 5-Minute Preflight Runbook, a pre-debugging checklist in the partner-built Zoom plugin (anthropics/knowledge-work-plugins), sets an order for user interface work in a Zoom Meeting SDK macOS app. It advises choosing the default/full UI first. Moving to a custom UI comes later, after joining and starting a meeting are stable. This advice is part of the runbook's first step, which confirms the integration surface.